While building a patent-landscape tool, an engineer wants the lead agent to clone itself occasionally for a deep analysis. For large batch reading, she wants only the cheap helper listed. She assumes a single agent list governs everything.

Claude Managed Agents (beta) keeps two lists. Within the `multiagent_20261001` block, `subagents` (delegation to individual threads) and `workflows` (runs for work with many pieces) each take their own `predefined_agents` list and their own `inline_agents` setting. The two lists can differ.

In this Python fragment of the lead's `multiagent` argument, `worker` is an agent created earlier:

```python
"subagents": {"type": "enabled", "predefined_agents": [worker.id, {"type": "self"}],
              "inline_agents": {"type": "disabled"}},
"workflows": {"type": "enabled", "predefined_agents": [worker.id],
              "inline_agents": {"type": "disabled"}}
```

Subagents include the worker plus `self`, a copy of the lead. Workflows include the worker alone.